Reading files and reaching the network carry a combined risk when one Agent Skill does both, and an enterprise reviewer should weigh that pairing during vetting. The pairing becomes visible once the reviewer has written down each bash command, each file operation and each tool reference that the Skill tells Claude to run. Producing that inventory is the review checklist step for identifying the Skill's tools and commands.